**Q: A teammate opened our self-hosted Claude Managed Agents server in a browser and the console page loaded without asking for a password. Did we misconfigure something?**

What your teammate saw is the default behavior. The console is a webpage that the self-hosted server serves on the same address and port as API requests, which is `127.0.0.1:8400` unless you change `server.addr`. It's on by default, and anyone who can reach that address can load the page with no credential.

Loading the page grants no ability to act. To do anything in the console, a person has to sign in through your identity provider. If you don't want the page served at all, you can turn the console off.